A monitoring job that waits for the Activity Feed in Anthropic's Compliance API to announce the end of each Security posture attestation can miss cases. Some end dates arrive with no activity at all, which is why waiting for one is unreliable. Some changes that could end an attestation also go without the activity for an automatic ending, the one with `action` `lapsed`. For attestations of manual security controls, `lapsed` never appears.